**Chat message has artifacts, but they aren't in the Code Artifacts list**

*A chat message I exported has entries in its `artifacts` field. None of them turn up when I call List Code Artifacts. Bug?*

It's not a bug. In the Claude Compliance API, the Artifacts listed in a chat message's `artifacts` field are a separate resource, and `GET /v1/compliance/apps/code/artifacts` does not return them. Paging further or removing filters won't make them appear.

Download them from their own endpoint, which takes an artifact version ID:

```
GET /v1/compliance/apps/artifacts/{artifact_version_id}/content
```

Compare the two paths closely: the download path for chat message artifacts has no `code` segment after `apps`. An export that wants both kinds has to use both endpoints.